**Q: I'm fairly new to plugins. I had Claude Code editing files under `~/.claude/plugins`, and there's a `.claude/skills` folder in there, but those skills never show up. Did I misplace something?**

Your files may be fine. Claude Code 2.1.321 (November 9, 2026) changed nested skill loading for exactly this location: `.claude/skills` folders inside `~/.claude/plugins` no longer load when Claude works on files there. On that version or later, having Claude edit files in the plugins directory does not bring those nested skills in, so their absence is expected. Running `claude --version` tells you whether your install includes this change.